The Clinical trials category of the Bio-Research plugin, in Anthropic's anthropics/knowledge-work-plugins GitHub repository, is written in plugin files as `~~clinical trials`, a placeholder for whatever clinical trials tool the user connects. Its included MCP server is ClinicalTrials.gov. One other option is listed for the category, the EU Clinical Trials Register.